Two minutes is enough for a corporate counsel to get working defaults for materiality thresholds and for the formats of issues memos, board minutes and disclosure schedules. In that time the user states a role, a practice setting and a jurisdiction, and picks the practice modules that apply from M&A, board, public and entity management. This is the quick path offered by `/corporate-legal:cold-start-interview`, the setup command of the corporate-legal plugin in Anthropic's claude-for-legal repository.